While listing the Claude API features behind a warehouse scheduling app, a developer looks each one up in Anthropic's feature eligibility tables. Her organization has a zero data retention (ZDR) arrangement. One row reads neither a plain yes nor a no, and she suspects it means the conversations get saved.

The value is "Yes (qualified)", and it doesn't mean that. Prompts and Claude's outputs are not stored. What is kept, briefly, is a bounded technical artifact that the feature needs in order to function.

To learn what the artifact is, she reads the Details column in the same row, which names it. The feature's own page documents what is held and, where a specific time to live applies, for how long. Anthropic commits to purging such data on the shortest practical time to live and never training on it without express permission.